**Context, context rot and compaction in Claude Code**

The *context window* is everything a model can see at one time while generating its next response. In Claude Code it is one million tokens long, and its contents go well beyond the chat itself. The system prompt, the conversation so far, every tool call and its output, and every file that has been read all occupy space in it.

Filling that space has a cost. Anthropic's April 15, 2026 guide "Using Claude Code: session management and 1M context" describes a slight impact on performance, often called *context rot*. The term refers to the observation that performance degrades as context grows. Two reasons are given: attention gets spread over more tokens, and older material that no longer matters begins to distract from the current task.

The window is also a hard cutoff. As a Claude Code session approaches the end of it, the task is automatically summarized into a smaller description, and the model carries on in a new context window. This process is *compaction*, and users can trigger it themselves too.

These ideas combine to explain poor automatic compaction. Anthropic reports often finding that bad compacts can happen when the model cannot predict where the work is heading. Suppose autocompact fires after a long debugging session and the next message is "now fix that other warning we saw in bar.ts." Since the session centered on debugging, the summary might have left that warning out. Context rot makes the problem harder, because by the guide's account the model is at its least intelligent point at the moment it compacts. With one million tokens available, users have more time to run `/compact` proactively, along with a description of what they want to do.